**Q: We run a shared gateway in front of several MCP clients. When is it allowed to cache a server's resource list once and hand it to everybody?**

When the result says `"cacheScope": "public"`. Under the Model Context Protocol 2026-07-28 schema, that value on a `resources/list` result declares that the response contains no user-specific data, in the same spirit as HTTP `Cache-Control: public`. Any client or intermediary, including a shared gateway or a caching proxy, MAY then cache the response and serve it across authorization contexts.

This permission doesn't extend to results marked `"private"`, the only other allowed value, whose caches MUST NOT be shared across authorization contexts. Check the field on each result before your gateway reuses it for a different caller.